A plan requested from Claude Code before a big change costs a few hundred tokens. The alternative can be far more expensive. A wrong 400-line diff that has to be reverted and regenerated costs thousands of tokens, and costs them twice, once for the bad version and once for its replacement. The turns spent explaining what went wrong add to that total, which is why planning first is one of the habits that stretch Claude Code usage.